**Does creating a federation rule also make the service account for me?**

*I assumed I could give the rule a name like "inference-worker" and Claude Platform would set up the identity.*

The rule points at objects that already exist, so create them first. In the Admin API's Python SDK, the service account comes from this call:

```python
sa = client.beta.organization.service_accounts.create(
    name="inference-worker", organization_role="developer"
)
```

The issuer, which describes where tokens come from, is returned by `client.beta.organization.federation.issuers.create`; keep it as `issuer`. When you call `client.beta.organization.federation.rules.create`, two arguments tie these together:

```python
issuer_id=issuer.id,
target={"type": "service_account", "service_account_id": sa.id},
```

Both references use the returned `id` rather than the name. Service account, issuer and rule calls all need an `org:admin` OAuth token, and an Admin API key is rejected for each of them.